**Reading compliance review notices from Rust (beta)**

Compliance review notices can be read in only one way with the Anthropic Rust SDK: as a page of results. The underlying request is `GET /v1/compliance/review/notices`, and the awaited value has the type `Page<BetaComplianceReviewNotice>`. A Rust program makes that request by passing `NoticeListParams` to `list`, the sole method on the beta accessor `client.beta().compliance().review().notices()`. Calls to create, retrieve or respond to a notice don't exist there.

```text
list(NoticeListParams)  -> Page<BetaComplianceReviewNotice>
```